An account whose users log in less often may be disengaging or heading toward churn, and it needs proactive outreach. The opposite change, a sudden rise in how often users log in, reflects greater engagement and deserves a follow-up to learn the reason. This pair of readings for login frequency is given in the Common Room signals guide, the reference file on signal types that accompanies the account-research skill of the Common Room plugin.